**Got page one of the Claude model list. How do I get page two?**

Take the `last_id` value from the List Models response and send it back as the `after_id` query parameter on your next `GET /v1/models` request. In the Claude API, `last_id` is the last ID in the `data` list you just received, and `after_id` returns the page of results immediately after that object.

```bash
curl "https://api.anthropic.com/v1/models?after_id=$LAST_ID" \
    -H 'anthropic-version: 2026-10-21' \
    -H "Authorization: Bearer $ANTHROPIC_API_KEY"
```

Here `$LAST_ID` is a shell variable holding the `last_id` from the earlier response. The field's type is string or null, so check that it has a value before using it.